**Decision Guide: Zoom Classic Scope Pairs With Identical API Lists**

Some of Zoom's classic OAuth scopes, the named permissions attached to Zoom APIs, come in pairs whose associated APIs match exactly. This guide draws on `classic-scopes.md` in the Zoom plugin of Anthropic's knowledge-work-plugins repository and shows which pair applies to a given need.

**If the app generates an app deeplink,** the candidates are `app:deeplink:write` and `app:deeplink:write:admin`, in the category Special. Both point to the "Generate an app deeplink" API.

**If the app reads surveys,** the candidates are `survey:master` and `survey:read:admin`, in Survey Management. Both carry the description "View survey information", and both list Get surveys, Get survey info, Get survey instances and Get survey answers.

**If the app shows who is assigned to a task,** `tasks_assignee:read` and `tasks_assignee:read:admin` each cover "Get assignees of a task". The admin version is described as "View account's task assignees".

**If the app changes assignments,** `tasks_assignee:write` and `tasks_assignee:write:admin` each cover "Add assignees to a task" and "Remove Assignee from task".

**If the app displays comments on a task,** `tasks_comment:read` and `tasks_comment:read:admin` each cover "Get a task's comments". Their descriptions separate them: "Read user's task comment" for the first and "View account's task comment" for the second.

**If the app posts or removes comments,** `tasks_comment:write` and `tasks_comment:write:admin` each cover "Add a comment to task" and "Delete a task's comment". The first is described in terms of the user's task comments and the second in terms of the account's.